**A weekly review of Inference hooks failures**

*Can I open Recent errors every Friday and go through the week's problems?*

The list won't hold a week. **Recent errors**, on the Inference hooks settings page for Claude Enterprise, keeps the 10 most recent failures and empties one hour after the last one. By Friday, a Tuesday incident followed by a quiet hour is gone, and a burst of 50 failures leaves only the final 10.

Entries are also sparse. You get the time of the failure, the error type, and a category: `webhook_error` for your endpoint or the connection to it, or `relay_error` for a failure within Anthropic's systems. Request content and your endpoint URL never appear.